**New to this. When a Claude Code cloud session runs on our own servers, where do its model calls go, and how does it log in?**

By default they go to the Anthropic API. In a Claude Code self-hosted environment, which is in public beta on Team and Enterprise plans, Anthropic's hosted control plane delivers the API endpoint to each session. The session then authenticates with an OAuth token that Anthropic issues and that is scoped to that one session. So the code runs on your machines, while model inference uses Anthropic's API unless you change it. The alternative is to send model requests to your own cloud account on Amazon Bedrock or Google Cloud's Agent Platform.